**Q: My understanding is that Base44 runs several AI models but defaults to Claude Sonnet. Is that accurate, and why that one?**

That's accurate. Base44, the platform that builds apps from natural language descriptions, has a multi-model design in which users choose which AI model generates their app. The team selected Claude Sonnet as the default "creative center." Anthropic's Base44 case study gives three technical reasons for the pick: Claude Sonnet's ability to understand intent from broad prompts, to generate clean code with proper structure, and to produce polished interfaces. Because users were free to choose their model, the multi-model design also became an unexpected way of validating the team's decision.